`ANTHROPIC_BEDROCK_REGION` and `--bedrock-region` are the environment variable and the flag that select Amazon Bedrock in the Anthropic CLI (`ant`). Either one is enough, and both need `ant` 2.15.0 or later. In the CLI's first-match-wins credential order, Bedrock comes after Microsoft Foundry and just before the active or default profile on disk.